One Claude Console credential both calls the Admin API and reads the Compliance API's Activity Feed: the Console Admin API key, prefixed `sk-ant-admin01-`. The same key type also reaches Safety Cases, provided it was made at a time when the Safety Cases API was available. To get one, open `platform.claude.com/keys/admin-keys`, the Admin keys page in the Claude Console.